Retrieve a Telemetry Destination, the Claude API endpoint `GET /v1/organizations/telemetry_destinations/{destination_id}`, has an example 200 response with eleven top-level fields: `id`, `created_at`, `delivery_health`, `display_name`, `endpoint_url`, `header_names`, `state`, `traces`, `type`, `updated_at`, and `workspaces`. In that example the `type` field carries the value `"telemetry_destination"`. Together the fields describe one OpenTelemetry destination belonging to an organization.